**Which compliance event follows each Skills API version operation**

Creating a skill version with `POST /v1/skills/{skill_id}/versions` on the Claude API produces the activity `platform_skill_version_created`. Removing one with `DELETE /v1/skills/{skill_id}/versions/{version}` produces `platform_skill_version_deleted`. Downloads are audited too: fetching a skill version's content through the Skills API is recorded as `platform_skill_version_content_downloaded`. All three appear in the compliance activity feed at `GET /v1/compliance/activities` and can be selected with its `activity_types[]` parameter.